A librarian has connected her catalogue lookup to Claude as a custom tool in the Messages API. She explained it in three words, "finds a book", and asks a colleague whether more explanation is worth writing.

Anthropic's Messages API reference says it is. The optional `description` string states what the tool does, and the reference advises making it as detailed as possible. Its reason is that the more information the model has about what the tool is and how to use it, the better it will perform. It adds that natural language descriptions can reinforce important aspects of the tool's input JSON schema, so she can repeat in words what the schema requires:

```json
{
  "name": "find_book",
  "description": "Looks up a book in the town library catalogue. Always supply title. Use the full title without the author's name.",
  "input_schema": {
    "type": "object",
    "properties": {"title": {"type": "string"}},
    "required": ["title"]
  }
}
```